Account admins of a construction-estimate app need a control for connecting their company's Claude organization, and the developer wants markup he can drop into the settings page. This is the Linked billing button of Claude Platform OAuth. Its sample HTML uses the same `claude-button` class and inline logo as the Claude sign-in button (path data shortened to `...`):

```html
<a class="claude-button" href="/claude/billing/link">
  <svg xmlns="http://www.w3.org/2000/svg" viewBox="0 0 24 24" width="20" height="20" aria-hidden="true">
    <path fill="#D97757" d="..."/>
  </svg>
  Link your Claude organization
</a>
```

The `href` points to his back end's route that starts the approval. The markup needs the Claude button CSS, the style rules for `.claude-button`, so the settings page must include them. Claude Platform OAuth is a Beta Service that can change and might not be suitable for production use.